Piping a list through `head` is the usual shell way to keep only the first few lines, but Anthropic's `ant` CLI can bound the results itself. To store a single agent ID from Claude Managed Agents (beta), a script asks for bare IDs and stops after one:

```sh
FIRST=$(ant beta:agents list --transform id -r --max-items 1)
```

Changing the server page size with `--limit` would not have this effect, because list endpoints auto-paginate. The flag that limits the total is `--max-items N`.